Besides activation, `already_registered` can show up on the Admin API request that attaches Amazon S3 External Storage (customer-owned storage, Enterprise Frontier Safeguards beta) to a workspace. A failure for `safeguards_storage` takes the same fix as at activation. A failure for `transcripts_storage` goes to your Anthropic account team. Where IAM roles have fixed names, the failure at attach has one more possible meaning: another organization has used the AWS account.